**Q: Our evaluation harness uses a separate account from our live app. Can it replay Claude Haiku 5.5 conversations that the app stored?**

That depends on how the two accounts relate. Thinking blocks from Claude Haiku 5.5, the `thinking` content blocks in its responses, work only in the account that produced them or in an account linked to it. An unrelated account falls outside that rule. The straightforward approach is to replay each stored conversation through the account that produced it, so it helps to record the originating account alongside every conversation you save. This behavior changed from Claude Haiku 4.5, and it matters only if you store conversations and replay them through a different account. Apps that stay within one account are unaffected.